A solutions consultant is tired of automations that run step one, step two and step three in fixed order, even when a page clearly needs something different. Reading about how AirOps builds its content agents, he wants to know how they avoid that rigidity.

AirOps, a startup that helps marketing teams gain visibility in AI search, gives its agents "playbooks." A playbook is a set of execution instructions that gives an agent dynamic, adaptive behavior. Claude reads and interprets the playbook, decides which AirOps tools to call, and executes across sections instead of marching through a rigid sequence. The decision about which tool comes next therefore rests with Claude as it interprets the instructions. These agents run in the AirOps agent runtime, which the company built on Claude and the Claude Agent SDK.